**Q: I've always put my Claude Code plugin's Markdown files in `commands/`. Is that still the way to go for a new plugin? This one only does one thing.**

For new plugins, `skills/` is preferred. The `commands/` directory is still the default location for flat Markdown command files, but new work should go in `skills/`, with one `<name>/SKILL.md` per skill, for example `skills/deploy/SKILL.md`.

A one-purpose plugin has a shortcut. Claude Code loads a plugin as a single skill when all three conditions hold:

- `SKILL.md` sits at the plugin root
- There is no `skills/` directory
- There is no `skills` key in the manifest, `.claude-plugin/plugin.json`